Someone who has a Claude Motion video and wants to keep editing it in Mirage first needs to bring the video into Mirage. A plugin in the Claude marketplace handles that import step, and its stated purpose is to let people edit their videos further once they are in Mirage. That plugin is called Claude Motion to Mirage, and its listing page on claude.com carries an "Add to Claude" link.